**Q: I hit my 5-hour limit in a Claude Desktop Code session and my next message is being held. Do I need to come back later and press send?**

On Claude Desktop v1.49585.0 (2026-09-08) or later, you don't. That release added automatic sending for Code messages held after you hit the 5-hour limit: they send when the limit resets. You keep control while they wait, since you can still edit a held message, cancel it, or send it early. If a held message is no longer what you want, change or cancel it before the reset, because otherwise it goes out on its own. The queue that holds these messages above the composer arrived in v1.46388.1 (2026-09-04).